Hana is building question answering over her firm's financial reports. Her search returns many passages, and she pastes all of them into the prompt because she has no way to pick the best few. Re-ranking with Claude, shown at Level 3 of the Claude Cookbook guide "Retrieval augmented generation" (July 2, 2024), narrows that pool. In the recorded run, the first retrieval returned up to 20 candidates, and the re-ranking step answered with comma-separated document indices that the Python code parsed into a list:

```
0,3,8
[0, 3, 8]
```

It typically chose three documents. Spacing varied, as in "1, 5, 15", so Hana's parser should accept both forms. It should also handle short lists: when only one candidate was retrieved, the output was `0`, parsed as `[0]`.